**Q: Most requests to my Claude agent use one or two tools out of the whole catalog. Can the other definitions stay out until they're wanted?**

Yes, that is what tool search does on the Claude API. Tool definitions that you defer are kept out of the model's context until Claude loads the ones it needs. Skills apply the same idea to instructions, so guidance for an occasional task doesn't have to sit in context from the start.

Deferring reduces input tokens, and each uncached input token adds to time to first token. It isn't free, though: it can add a call or add tokens elsewhere, and the model may spend turns fetching what it used to read inline. Let your eval decide whether to keep it, and make the switch between conversations.